**Q: How does one actually get access to MCP tunnels? A colleague says "request the preview," another says "ask our Anthropic contact," and I can't tell who's right.**

Both are right, for different products. MCP tunnels let Claude use Model Context Protocol (MCP) servers inside your private network, and the way in depends on where you'll use them:

- **Claude Platform** (apps and agents built with the Messages API or Claude Managed Agents): the feature is in research preview, and you request access to that preview.
- **Claude Enterprise** (organization members working in claude.ai): the feature is available, and you ask your Anthropic account team for access.

If the same server is needed in both products, follow both routes and set up a tunnel for each.